A property-listing startup is moving its description-writing agent onto its own servers. Until now, each job came with an uploaded floor-plan file and the GitHub repository that holds the listing templates. The developer plans to attach the same things after the move, both for one-off jobs and for a recurring refresh.

That plan won't carry over. In Claude Managed Agents (beta), a `self_hosted` environment accepts exactly one resource type: `memory_store`. A session that includes a `file` or a `github_repository` resource is rejected by the API with a 400 error. Scheduled deployments aimed at a self-hosted environment are held to the same rule, so the recurring refresh gets no exception.

Memory stores can stay attached. For the floor plans, the developer drops the `file` resource and stages files for the session, which is how a self-hosted session receives its own input files.